# Cache token counts stuck at zero in Claude Code on Bedrock

Zero cache reads and zero cache writes, turn after turn, call for a check of what your provider supports for the chosen model. Caching support differs from model to model, as do the shortest prefix (the opening part of a request) eligible for caching and access to a one-hour cache lifetime. For Claude Code sessions running on Amazon Bedrock, the list to consult is the supported models, regions, and limits that Amazon publishes in its Bedrock documentation on prompt caching.